The `list` action pattern shows why pattern-based rules need review before upgrading self-hosted Claude Managed Agents to 0.20.0. If your own authorization service, or policy engine, controls access in place of the built-in roles and allows every `list` action, people can read each other's memories in 0.20.0. That release renames some actions and splits others into narrower ones. Review each rule that matches actions by a pattern, and do it before upgrading the servers.